**Q: We'd like to label Claude projects with cost codes. Is there a way, and who gets to apply the label?**

On Claude Enterprise there is: project tags, which are in beta, and cost codes are the example Anthropic gives of such a tag. In the redesigned Claude projects announced on November 30, 2026, tags can be added to new projects by the member who created them, with some limits. Upgrades are covered as well. Classic projects, the older folder-style kind, can in some cases be upgraded to the redesigned kind, and projects upgraded after November 30 keep their tags.